An IT help desk technician, Oluwaseun, narrows a search to the company's ticket tracker and gets zero hits, even though he knows the ticket exists. His company's search runs on a backend that is compatible with Glean's API.

The filter name may be the problem. The Glean API reference in the enterprise-search skill, from Anthropic's claude-tag-plugins repository, notes that backends may expose additional internal datasource names, such as wikis, ticketing and people directories. A datasource is the source app that a document comes from, and a backend may use a different name for a source than real Glean does.

The reference's advice is to retry without the filter when a datasource filter returns nothing. Oluwaseun removes `datasourceFilter` from his `/rest/api/v1/search` request and sends the same query again:

```json
{"query": "printer offline", "requestOptions": {"facetBucketSize": 10}}
```

Each result's `document.datasource` field shows the source app name that the backend uses.